What counts as full agreement between a logged sign-off and today's result? A developer at a translation agency needs the exact test before silencing anything.

In the Compliance API's Security posture check, a displayed attestation (sign-off) is a Match when three things hold. `attestation.attested_at` equals the `created_at` of the newest stored `attested`, `changed`, or `renewed` activity, compared as times rather than strings. `state` is `in_force`, with `null` read the same way. The statuses pair, as in this Python lookup from activity `status` to response `status`:

```python
PAIRS = {
    "completed": {"attested_completed"},
    "accepted_risk": {"attested_accepted_risk", "failed_check_accepted_risk"},
    "control_failed": set(),
}
```

Nothing pairs with `control_failed`. When the time matches and `state` is `in_force` but the statuses do not pair, the verdict is Look into. The developer contacts Anthropic support once, provided the next run that reads the organization shows the mismatch again.